At a newsroom, a fact-checking agent records verified claims in a shared file, and editors notice that a parallel session keeps reading an older copy for a while. The agent runs on Claude Managed Agents (beta) in self-hosted sandboxes, and the file sits in a memory store, which each `EnvironmentWorker` reconciles after tool calls, at most once per sync interval. One session's change reaches another running session only after both have synced.

Shortening the interval narrows that stale window, at the cost of more memory-store requests. The default is 15 s and the minimum is 5 s. Units differ by SDK, which matters when copying a value between languages:

- Python: `memory_sync_interval`, in seconds, such as `memory_sync_interval=5`
- TypeScript: `memorySyncIntervalMs`, in milliseconds, such as `memorySyncIntervalMs: 5_000`
- Go: `MemorySyncInterval`, a duration, such as `MemorySyncInterval: 5 * time.Second`

`None`, `null` or a negative duration is not a faster setting: it disables memory support entirely.